# Design Review: An Orders API Key in a Managed Agents Deployment

**Proposal.** An agent on Claude Managed Agents (beta, header `managed-agents-2026-04-01`) calls an orders service from `bash` scripts. The author plans to write the service key into a file in the sandbox, where `bash` and the file tools run, and to limit the environment's allowed hosts to the orders service.

**Comment 1: sandbox code can use the key.** If the agent is tricked into running a script, that script may try to send the key to an outside host or use it to read every customer's orders. The controls for this risk are credentials in vaults, limited networking, and approvals for risky actions. The proposal includes only the second.

**Comment 2: move the key to a vault.** Vault secrets live outside the sandbox. With an environment variable credential, code in the sandbox sees a placeholder instead of the secret. Its use is limited by three things: the hosts the credential allows, its injection location, and the environment's allowed hosts. If the service were reached through an MCP server, an MCP credential would never enter the sandbox and would be limited to the MCP server URL it is for.

**Comment 3: the host list leaves a gap.** One limit is no substitute for another. The orders service is an allowed host, so the host restriction does nothing to stop the agent from using the credential there.

**Comment 4: narrow the key at its issuer.** Managed Agents settings do not reduce a key's permissions. Restrict them at the orders service that issued it.

**Comment 5: scope.** These settings do not secure custom tools, MCP servers, or self-hosted infrastructure that you run. Review any such component separately.